**Q: I'm new to this. When a teammate mentions @claude on an issue, what does Claude Code Action actually do? Is it only for answering questions?**

It goes further than answering. A mention like that, in a workflow with no `prompt` input, puts Claude Code Action into tag mode, which is also called Interactive Mode. In tag mode the action creates a tracking comment with progress checkboxes, and it has full implementation capabilities. The intended uses are interactive code assistance, Q&A, and implementation requests, so your teammate can ask a question about the code or ask for a change to be implemented. Tag mode is described in the experimental features documentation of anthropics/claude-code-action, where experimental features are marked unstable and not supported for production use.